**We bumped effort up to `xhigh` for a hard refactoring job on Claude Opus 5 and left the rest of the request alone. Now the Claude API rejects it. What broke?**

Look for this setting in the request:

```text
thinking: {"type": "disabled"}
```

Claude Opus 5 allows thinking to be disabled only at effort `high` or below. Combine that setting with effort `xhigh` or `max` and the API returns a 400 error, so raising effort made your request invalid.

There are two ways out. Remove the disabled setting and keep `xhigh`; thinking is on by default for Claude Opus 5, so nothing extra is needed to enable it. Or, if thinking has to stay off, bring effort back down to `high` or lower.